**Troubleshooting: `check-gateway` results that mislead**

On a self-hosted Claude Managed Agents server, `cma-server check-gateway` tests how an MCP gateway treats agent tokens, the short-lived JWTs that the server signs to name an agent. The entries below concern MCP server entries that use `agent_token_header`. With that field, a vault credential (a stored secret for the MCP server) goes in `Authorization`, and the agent token goes in `Agent-Identity-Token`.

**The run passed, but it says nothing about `Agent-Identity-Token`.**
Cause: a run covers a single header, and the default is `Authorization`.
Fix: run the command again with `-agent-token-header`, which switches the test to `Agent-Identity-Token`.

**Every run fails, although the receiver's token checks look right.**
Possible cause: the receiver lists tools only when a vault credential is present. The command sends none, so failure is certain against that kind of receiver.
Fix: test the receiver in a session, where the server sends the vault credential along with the token.

**The session works. Is the agent token actually required?**
A working session doesn't answer that, and `check-gateway` doesn't either. Neither one shows that the receiver turns away a vault credential arriving with no token.
Fix: get confirmation from the receiver's owner.

**Reading the output.** The command prints a line per request with the gateway's answer. A passing run then prints a line starting with `check-gateway: PASS` and exits with code `0`. A failing run explains the problem on a line starting with `check-gateway:` and exits with code `1`.